Removing the material that a Claude Managed Agents dream is working from breaks the run instead of being blocked by the dream's guard. For example, a cleanup script might delete an input session, or archive or delete the input memory store, while the dream (research preview) is still `pending` or `running`. The 400 response guards only against archiving the dream resource. A lost session surfaces as the error `input_session_unavailable`, and a lost store surfaces as `input_memory_store_unavailable`.